Checkpoints of the Access Transparency log (beta, Compliance API) are signed statements that commit to every entry so far. Those served before February 5, 2027, have an ECDSA signature and nothing else. Those served from that date have two signatures, one ECDSA and one ML-DSA-65. Anyone who verifies with the `axt-verify` tool has nothing to do about the change, because the tool checks the signatures from whichever keys its release has built in.